# Walkthrough: reading a view-only doc in Claude Docs by keyboard

Marcus opens a project plan in Claude Docs that he can only view. Its list of doc tabs (the doc's tabs) is shown beside the text. He uses Windows, where Return is labeled Enter.

Pressing Escape from the text takes him straight to that list, as it does in any doc limited to viewing or commenting. If the toolbar has no buttons for him, Tab from the panel's header gets there too. His screen reader calls the list the "Tabs" landmark.

On a row, the Right arrow shows subtabs, along with headings for the current doc tab when it has two or more, and the Left arrow hides them. Enter or Space opens a doc tab while focus remains in the list. On a heading, the same keys move him to that heading in the text.

Back in the text, Tab steps through links, mentions of doc tabs or other docs, video play buttons, and any wide table, which he can then scroll with the arrow keys. If the doc has buttons beside headings for collapsing or expanding sections, each appears as focus reaches it, and Enter or Space uses it.

When Tab lands on a mention, Enter opens it. Outside view-only docs, Enter alone wouldn't work: the mention has to be selected with the arrow keys and opened with Alt+Enter (Option+Return on Mac).

On a website link, Enter shows the address with buttons to open or copy it. Focus is on "Full URL," so he presses the Right arrow once to reach "Open link," and Enter opens the site in a new tab.